An app that shows users a summary of Claude's reasoning beside the answer sets a display mode for extended thinking. With the Claude API's beta Rust SDK (the `anthropic` crate), that mode is attached to the adaptive thinking config before the config goes onto the request, subject to the settings the chosen model accepts. The chained method is `.display(...)`, and the value for a summary is `ThinkingDisplayMode::Summarized` from `anthropic::types::messages`.

```rust
use anthropic::types::messages::{ThinkingConfigAdaptive, ThinkingDisplayMode};

let config = ThinkingConfigAdaptive::new().display(ThinkingDisplayMode::Summarized);
let message = client.messages().create(params.thinking(config)).await?;
```